**Safety Cases API: 429 and 503 errors**

A 429 or 503 error from the Safety Cases API calls for retrying the request later. Two platforms add a second step. On Claude Platform on AWS and on Claude Models on Google Cloud (Anthropic managed), message reads have a rate limit, and you should keep them within it. A message read is a request to read a flagged message.